**Where personal connectors apply in Claude Tag**

Personal connectors, the tools a user adds to their own claude.ai account such as Gmail or Google Drive, apply in that user's one-to-one DMs with Claude in Claude Tag. Claude can also use them in a Slack channel, with two limits: the use is for that user's own tasks, and it happens after the user allows it.